Priya is building a research assistant for a small publishing house. Each time an editor opens a new project, her backend has to start a fresh run of the agent, and her admin screen has to show the runs that already exist.

The beta Sessions API on the Claude platform covers both needs with one path and two HTTP methods. A `POST` to `/v1/sessions` is the Create Session operation, and a `GET` to the same path is List Sessions:

```
POST /v1/sessions
GET  /v1/sessions
```

Priya wires the "new project" button to the `POST` call and the admin screen to the `GET` call. Neither path contains a session ID. Operations on one particular session use a different path, `/v1/sessions/{session_id}`. The Sessions API is in beta.